**How to start a skill from Anthropic's template/SKILL.md**

A skill is a folder of instructions, scripts and resources that Claude loads dynamically for a specialized task, and each skill in the anthropics/skills GitHub repository has a `SKILL.md` file in its own folder. The repository's starter file, `template/SKILL.md`, contains three placeholders, and an author working from it replaces each one.

1. **Keep the frame.** The file opens with YAML frontmatter, a block of fields between two `---` lines, and continues with a Markdown body. The template's frontmatter has two fields only.

2. **Change the name.** The first field ships with a stand-in value, which the skill's own name replaces:

   ```yaml
   name: template-skill
   ```

3. **Rewrite the description.** The second field carries its own directions as placeholder text:

   ```yaml
   description: Replace with description of the skill and when Claude should use it.
   ```

   A replacement that follows these directions covers both what the skill is and the situations in which Claude should use it.

4. **Write the instructions.** Below the frontmatter, the body of the template is a single heading, "# Insert instructions below". It marks the place for the skill's instructions.

According to the repository's README, skills teach Claude how to complete specific tasks in a repeatable way, such as creating documents with a company's brand guidelines or analyzing data using an organization's specific workflows.